**Post-incident review: a byte order mark held up a response**

*Context.* Our team uses Enterprise Frontier Safeguards (beta) with an Amazon S3 Case bucket. Anthropic writes a Safety Case there when it wants a set of messages investigated, and we have 7 calendar days to answer with a JSON response file under `review-responses/`.

*Day 5.* A reviewer saved the response with Windows PowerShell 5.1 and uploaded it. An hour later the Safety Case file showed `status.type` as `open`. The reviewer took no action, which was correct: Anthropic checks that prefix on a schedule, and a day should pass before a close is expected.

*Day 6.* The status was unchanged after a full day. No error had arrived, and none would have, since Anthropic gives no notice of an invalid file. A status that is still `open` at that point calls for comparing the file with the validity rules and replacing it. The comparison found a byte order mark, which PowerShell 5.1 adds and which causes Anthropic to treat the file as no response.

*Day 7.* The reviewer uploaded a plain JSON replacement without the mark.

*Day 8.* Anthropic read the replacement and rewrote the Safety Case file, setting `status.type` to `closed`. We then read `status.reason` in the rewritten file. The late read cost us nothing, because a valid file written within the 7 calendar days counts regardless of when Anthropic reads it.

*Actions.* Reviewers now check each file for a byte order mark before upload and re-read the Safety Case file one day after.